Eager to start, a microbiology graduate student named Ana opened Claude and asked how to improve her assay. The reply could have been written for any lab in the world, and she closed the tab disappointed.

AI Fluency for Scientists (beta), on Claude Academy, puts two steps ahead of a question like hers. The section "Lay the groundwork" advises that before you give an AI your work, you plan how you will collaborate with it and decide what data you feel comfortable sharing. Learners finish it with their own rules for sharing.

The next section, "Give AI the context and goals it needs", explains Ana's result: AIs tend to give generic answers unless they have context about your work. It shows what an AI needs to know, such as her research, methods and goals, and how to make that context persist between sessions.